Before he recommends an add-on to his department, a core facility manager wants an inventory. How many outside data connections does it bring, and which kinds of analysis does it cover?

For Anthropic's Bio-Research plugin, found in the anthropics/knowledge-work-plugins repository on GitHub, the count is 11 MCP server integrations and 5 analysis skills, consolidated into a single package for life science researchers. The MCP servers are the plugin's data sources and tools, and the skills are its analysis workflows.

The five skills are:

- Single-Cell RNA QC
- scvi-tools
- Nextflow Pipelines
- Instrument Data to Allotrope
- Scientific Problem Selection

Because everything comes in one package, the manager can point colleagues to one plugin. After installing it, they can run `/start` to see the available tools.